`client.beta.agents.create()` in the Python SDK creates a Claude Managed Agents (beta) agent, and its `tools` argument can require approval for the whole agent toolset. Pass `name` and `model` along with an `agent_toolset_20260401` entry whose default permission policy is `always_ask`:

```python
agent = client.beta.agents.create(
    name="Coding Assistant",
    model="claude-opus-5-6",
    tools=[
        {
            "type": "agent_toolset_20260401",
            "default_config": {
                "permission_policy": {"type": "always_ask"},
            },
        },
    ],
)
```

Every tool in the agent toolset then waits for your approval on each call.